# Requirements memo: keyword search over remote session tool activity

**Scope.** The search feature indexes tool calls and results from remote (cloud) session transcripts, fetched from the Compliance API at `/v1/compliance/apps/sessions/remote/{session_id}/messages` by a Claude Enterprise organization.

**R1. Index `tool_use` inputs and `tool_result` blocks alike.** Claude can, in some organizations, route connector text through a file and keep it out of the conversation. The text then normally surfaces as additional `text` entries closing the `tool_result` block, and an input-only index would not find it. This requirement is specific to remote transcripts, since local session transcripts do not include these entries.

**R2. Fetch with `tool_result_max_bytes=-1`.** Each file entry is truncated to 10,000 bytes by default, so a keyword beyond that point would be lost. If the indexer is later extended to chat messages, the parameter there is `tool_result_max_chars`, and its default is 10,000 characters.

**R3. Parse inputs only when they are whole.** A `tool_use` block cut off by `tool_use_input_max_bytes` carries `"truncated": true`, and its input is no longer valid JSON. The indexer either leaves that input unparsed or raises the cap and fetches the transcript again.

**R4. Label a hit as confirmed sent text only after a hash match.** Text sent to a connector is referenced in `input` as `sha256:<hash>:<path>`, and its entry opens with the line `[Text from file sha256:<hash>:<path>]`. That line alone is not proof, because a tool can return text that looks like an entry. The check works as follows:

1. Require an untruncated entry.
2. Drop its first line.
3. Compute the SHA-256 hash of the remaining UTF-8 text.
4. Compare the result with the hash in `input`.

Entries for connector results saved to a file have no hash, so they cannot pass through this check.